Priya is writing an extension for Claude Code that gives other plugins a new capability to call, and she wants one agreed place to describe its shapes so that nobody has to guess them from her implementation.

Claude Code mods have a rule for this, the noun contract. A mod is a plugin whose behaviour lives in a hooks module, with hooks written as functions `($, e, next)`. A noun is a member of `$`, such as `$.telemetry`. When a mod adds a noun to `$` in the `engine.create` fold, it owns that noun's types and keeps them in a single file, its `types/index.d.ts`.

Priya's file must be a declaration file with no imports. It exports the types that make up the noun, each named for the noun, and it declares the noun on `EngineInterface` in `claude-code`.